A user has just approved access, and Zoom has sent them back to Kwame's event-planning app with a code. Kwame, the app's backend developer, has to decide what to do with the code and what to save.

The guide "Building a SaaS App with Zoom OAuth Integration", in the partner-built Zoom plugin for Claude in Anthropic's knowledge-work-plugins repository, exchanges the authorization code for two tokens and writes them to the user's record:

```javascript
const { access_token, refresh_token } = await exchangeCode(code);

await db.users.update({
  zoom_access_token: encrypt(access_token),
  zoom_refresh_token: encrypt(refresh_token),
  token_expiry: Date.now() + 3600000
}, { where: { id: userId } });
```

Both the `access_token` and the `refresh_token` are encrypted before storage, because the guide requires tokens to be encrypted at rest. The `token_expiry` field is set to `Date.now() + 3600000`, one hour later, and the app checks it afterward to decide when a refresh is needed.